**Q: After a meeting I usually have either a transcript or my own scribbled notes. How does Unpaid Intern handle those?**

The command for this is /debrief, and it accepts either form. In the Unpaid Intern plugin on the Claude marketplace, /debrief turns a transcript or notes into four things: decisions, follow-ups, a meeting row and sources. The plugin's listing says that its follow-ups come with owners and dates and that its output is kept in plain files you own. When you only need to record a single commitment, the separate /capture command logs one with its owner, date, deliverable and source.